Claude Science, Anthropic's agentic research app, rests on five design choices that Anthropic says make it suitable for scientific work. They are persistent kernels, full provenance on every artifact, a background reviewer, plans before actions with permissions the scientist can see, and built-in biosecurity safeguards. Anthropic's product overview presents the five together under the heading "Analysis that holds up under review."